Claude Code's built-in subagent types include general-purpose agents, Plan agents and Explore agents. A subagent is an isolated Claude instance with its own context window. General-purpose agents handle complex multi-step tasks. Plan agents research codebases before presenting implementation strategies. Explore agents are optimized for fast, read-only code search. Anthropic's April 2026 guide lists these three among several built-in types.